**curl pattern for Update Google-Managed Project Data Controls**

Update Google-Managed Project Data Controls, a beta Claude API endpoint, is called from curl like this:

```bash
curl https://api.anthropic.com/v1/organizations/providers/google/projects/$PROJECT_NUMBER/data_controls \
    -H 'Content-Type: application/json' \
    -H 'anthropic-version: 2026-10-21' \
    -H 'anthropic-beta: google-managed-data-controls-2026-09-01' \
    -H "Authorization: Bearer $ANTHROPIC_API_KEY" \
    -d '{}'
```

The JSON passed with `-d` holds `cmek` (the customer-managed encryption key control), `storage` (the customer-owned storage control), or both. A control left out stays as it is. `$PROJECT_NUMBER` is the number, not the ID, of a Google Cloud project that the organization has proved it owns. The credential must identify a user or service account, since an Admin API key gets a `403` error.